A team lead at a travel startup, Amara, wants to spread training across a sprint and needs to know how the material divides up. The Claude Academy course "Claude on Google Cloud", about using Anthropic models through Google Cloud's Agent Platform, has eight sections:

1. Accessing Claude with the API
2. Prompt evaluation
3. Prompt engineering techniques
4. Tool use with Claude
5. Retrieval Augmented Generation
6. Features of Claude
7. Model Context Protocol
8. Agents and workflows

Amara can schedule "Accessing Claude with the API" first, since it is the starting point for the fundamentals. She should also make sure everyone has a Claude API key before the Model Context Protocol section, whose project calls the Claude API directly.